Before a property-listings startup has signed off a single security control, its developer wants mock data showing what day one will look like in the team's overview screen.

The screen will read Security posture results from the Compliance API, and the baseline without any attestation (a person's recorded verdict on a control) is well defined. An automatic control whose check passes has `status` `passed`, `matches_profile` or `exceeds_baseline`, each with `rating` `passed`. When the check fails, `status` is `failed` or `review`, and both carry `rating` `failed`.

Manual controls start differently. They report `not_attested`, or `attestation_not_enabled` where nobody can attest to the control, and both statuses are rated `not_attested`. In all of these fixtures the `attestation` field should be present and set to `null`, since the endpoint never leaves a field out.